**Q: Shouldn't the proxy image for Claude Enterprise MCP tunnel 3.0.0 be version 3.0.0 as well? I'm seeing a different number and wondering whether I have the wrong image.**

A different number is expected. The release takes its name from the Helm chart version, and the proxy image is versioned on its own. Release 3.0.0 of the MCP tunnel stack (December 15, 2026) shipped the proxy image `tunnel-gateway` at `v1.0.0`, with this digest:

```text
sha256:c146ff0fe686494319ef97252d598165e0ae04f75ab0be15b1639bb4db176593
```

If your image shows `v1.0.0` and that digest, it is the proxy image from 3.0.0. The image was published for `linux/amd64` and `linux/arm64`, and it also ran the setup component in that release. On Docker Compose, your image digests are in the deployment directory's `.env` file.